**I thought Claude Tag credential IDs never change, but ours did after a teammate typed in a new secret. What happened?**

The `id` depends on how the secret was replaced. When a person enters a secret in claude.ai, the credential gets a new `id` and the Activity Feed records `ccr_agent_proxy_credential_rotated`. That event links the two values: the old one is in `previous_credential_id` and the new one is in `credential_id`.

A request to the Claude Tag API (beta, Claude Enterprise organizations only) behaves differently. The credential keeps its `id`, and the feed records `ccr_agent_proxy_credential_updated`. If your scripts store credential IDs, update them from the rotated event after someone changes a secret in claude.ai.